Tomás, in-house counsel at a logistics company, reads a customer's letter alleging late deliveries and concludes that the complaint is at least arguable. He wonders whether to answer it point by point.

The `/demand-received` skill, part of the litigation-legal plugin in Anthropic's claude-for-legal repository, calls that route Option A, the substantive response. According to the skill, it fits when the sender's demand has merit or is at least debatable, because a reasoned reply protects the record. The skill also states the cost: a substantive response commits the company to a position in writing.

If Tomás chooses it, the next step is the plugin's `/demand-intake` skill, with fields pre-populated for a counter-response letter. `/demand-received` itself does not send a response; it stops at the triage decision.